Adaeze watches spending for a three-person startup whose developers leave Claude Code in auto mode most of the day. She has two questions: whether all the automatic permission checks add cost, and why the token totals never seemed to include cached tokens.

Claude Code 2.1.221 touched both. It reduced prompt-cache costs for auto-mode permission checks by reusing the cached conversation prefix, the earlier part of the conversation already held in the cache, across decisions.

The same release changed the Stats panel to count cache tokens in its token totals. The panel now breaks usage into four categories: input, output, cache read and cache write. Adaeze can ask a developer to open the Stats panel and see how tokens divide among them.